**Reading guide: three passes through the EFS setup file before you run it in AWS**

When you connect an Amazon S3 bucket as customer-owned storage for Enterprise Frontier Safeguards (EFS, in beta), the **Create in AWS** step in the Claude Console hands you a CloudFormation template or a Terraform file. Read it before running it. It contains each role's full policy, with every action and condition written out.

**Pass 1: who comes in.** Anthropic's callers are IAM roles in Anthropic's own AWS account, with names that begin `anthropic-storage-broker-` or `anthropic-review-broker-`. They make two calls, `sts:AssumeRole` and `sts:SetSourceIdentity`, and direct them only at this setup's roles in the AWS account that holds the bucket. The setup files grant those callers nothing further. Anthropic's work in Amazon S3 and AWS KMS then runs as the setup's roles, which are principals in your account.

**Pass 2: what the roles can do with the key.** Look at the KMS permissions. Each one covers a single key, the one that the file creates for this bucket. On `kms:GenerateDataKey` and `kms:Decrypt`, look also for the `kms:ViaService` condition, which names Amazon S3 in the bucket's region. Its effect is that a role encrypts and decrypts only through Amazon S3 and can't do so by calling AWS KMS itself.

**Pass 3: what you may set.** Exactly one value is yours: `ReviewExpiryDays` in CloudFormation, or `review_expiry_days` in Terraform. It sets how many days pass before Safety Case files and your team's responses expire. The default is 2,555 days, roughly 7 years, and the ceiling is 9,999. An unfinished review doesn't protect a file from expiry, so talk to your Anthropic account team before entering a low number.